**Showing an operator's message at gateway sign-in**

An operator running a Claude apps gateway can put wording of their own in front of people who are signing in. Since Claude Code 2.1.319, that text can appear both on Claude Code's sign-in screen and on the verification page that the gateway shows in the browser. Using it is optional, and the gateway setting for it is `login_notice`.